**Can the prep doc quote a market article Claude found online or remembers?**

It can't. Under the `/pre-meeting` skill in Claude for Financial Advisors, outside content enters the prep document only from a connected, vetted provider, such as a research platform. A web search that Claude chose to run, a fetched link and Claude's own recall are all excluded, although a search the advisor asks for counts as the advisor's own. When no vetted provider is connected, the document uses no outside source at all, and a market topic appears as a plain-English discussion point. The skill's stated reasons are that web results are often wrong or lack context, and that unvetted content swaying a client's decision is a liability.